Yusuf maintains a reporting dashboard for a research group. His nightly job reported success, but one patient is missing from the results, and he wants to know how both things can be true.

The job sends a FHIR batch Bundle, a request whose entries are processed independently. A batch can return HTTP 200 OK overall while its `"batch-response"` holds mixed per-entry results. The example in the `fhir-developer` skill of Anthropic's Claude for Healthcare plugin has three entries, with 200 OK, 404 Not Found and 201 Created. The failed entry reports its error in `response.outcome` as an OperationOutcome, a resource that lists issues, with severity `"error"` and code `"not-found"`:

```json
{
  "response": {
    "status": "404 Not Found",
    "outcome": {
      "resourceType": "OperationOutcome",
      "issue": [{"severity": "error", "code": "not-found"}]
    }
  }
}
```

Yusuf changes the job to check every entry's `response.status` as well as the overall HTTP status.